**Three models in `fallbacks`, two support async tools. Won't the API just skip the third?**

It won't. One model in the `fallbacks` list without async tool support is enough for the Claude Messages API to reject a request that uses async tools, meaning one with the wait tool, a running result, or a late result. You get the 400 error `uses async tools, which that model does not support`, and the API returns it before it calls Claude.

In your case, either delete the third model from the list or replace it with a model that supports async tools. Do this for every unsupported entry. If deleting them leaves no models in the list, leave the `fallbacks` field out of the request.